On the first day of term, a university's platform engineer watches course sections all request their meetings at once, faster than his system can send them on. A colleague reviewing the code also asks whether incoming notifications should be saved first and checked afterwards.

The Zoom plugin, a partner-built plugin for Claude, has a core rule for each question in its high-volume meeting pattern. For the burst, the rule reads "Queue everything that touches Zoom when you need backpressure control." Backpressure control means holding work back when it arrives faster than it can be handled, and the rule applies when that control is needed. For the ordering question, the rule is "Verify webhook signatures before durable write." The check therefore comes first and the save second, which matches the plugin's webhook ingress path, where Signature Verification precedes the Durable Queue.